The paths for offering Enterprise Frontier Safeguards (EFS) to customers number three. EFS, in beta for customer traffic, keeps customers' safety data in a bucket that the company serving Claude or the customer holds. On the first path, the company holds the key and bucket for a promptable offering, where end users send open-ended prompts and get open-ended output. On the second, it holds them for a non-promptable offering. On the third, the customer holds them, whichever kind of offering it is. All three open with one organization setup, done once, covering terms, bucket and workspaces.